**Q: How do I find out whether a cost basis run in TRES Finance has finished, and what can the answer be?**

A: Use the GraphQL query `costBasisGetStatus`, as the tres-cost-basis skill in the TRES Finance plugin for Claude Code does:

```graphql
query CostBasisGetStatus {
  costBasisGetStatus {
    status
    firstStartedAt
    lastFinishedAt
    updatedAt
  }
}
```

Four fields come back: `status`, `firstStartedAt`, `lastFinishedAt` and `updatedAt`. The `status` field holds one of three values: `DONE`, `IN_PROGRESS` or `ITEM_NOT_FOUND`. That last value means the organization has never calculated cost basis. The skill uses this query when a user asks whether the calculation is running, whether it is done or when it last ran, and for `DONE` it tells Claude to report when the run last finished.